**Where to read a Slack workspace's model, reply mode and guest policy**

A Claude Tag Slack workspace fetched from the Claude API reports values such as these:

```json
"guest_policy": {"type": "allow"},
"reply_mode": {"type": "automatic"}
```

In the example response, those two sit beside four other values named `enabled`, `environment_id`, `instructions` and `model`. The call that returns them is Get Slack Workspace, a beta endpoint at `GET /v1/organizations/claude_tag/slack_workspaces/{id}`, and all six are members of the response's `settings` object.